**A working curl command for a Bedrock memory version?**

*Could someone show me the whole command? I keep wondering how to authenticate when I read a memory version from a memory store on Amazon Bedrock.*

The documented request for the beta Retrieve a Memory Version endpoint is signed with AWS SigV4, using your AWS credentials:

```bash
curl https://bedrock.$AWS_REGION.amazonaws.com/anthropic/v1/memory_stores/$MEMORY_STORE_ID/memory_versions/$MEMORY_VERSION_ID \
    -H 'anthropic-version: 2026-10-21' \
    -H 'anthropic-beta: managed-agents-2026-04-01' \
    --aws-sigv4 "aws:amz:$AWS_REGION:bedrock" \
    --user "$AWS_ACCESS_KEY_ID:$AWS_SECRET_ACCESS_KEY" \
    -H "x-amz-security-token: $AWS_SESSION_TOKEN"
```

The region appears twice, in the hostname and in the `--aws-sigv4` string. The access key ID and secret go in `--user`, and the session token travels in the `x-amz-security-token` header. Set `MEMORY_STORE_ID` to your `memstore_...` ID and `MEMORY_VERSION_ID` to the `memver_...` ID that you want.